**Step 1 of idea-generation: search criteria**

The idea-generation skill in anthropics/financial-services opens by telling Claude to ask the user for six parameters:

- **Direction:** long ideas, short ideas or both
- **Market cap:** large, mid, small or micro
- **Sector:** a specific sector or cross-sector
- **Style:** value, growth, quality, special situation or event-driven
- **Geography:** US, international or global
- **Theme:** any specific thematic angle, such as AI, reshoring or aging demographics